**Slash commands of the Multi-Agent Research System demo**

The Multi-Agent Research System, the Python `research-agent` demo in `anthropics/claude-agent-sdk-demos`, provides five slash commands, which are typed inputs that begin with `/`:

- `/research <topic>` starts focused research on any topic.
- `/competitive-analysis <company>` analyzes companies or products.
- `/market-trends <industry>` researches industry trends.
- `/fact-check <claim>` verifies claims and statements.
- `/summarize` summarizes all current research findings.

The first four are followed by an argument, while `/summarize` is listed without one.